**Q: Checking my understanding: if an external provider says an agent's payment went through, OnChainDiligence doesn't just merge that statement in with its evidence, right?**

That matches how the Claude marketplace listing for OnChainDiligence describes it. The listing states: "Provider claims and independently observed evidence remain explicitly separated." A provider claim is what an external provider says happened, while independently observed evidence is the other category, and OnChainDiligence keeps the two apart. OnChainDiligence is presented in the listing as independent evidence and reconciliation infrastructure for autonomous-agent payments, and it treats what a provider claimed and what verifiable evidence establishes afterward as separate questions.